# Configuration review: a Claude Desktop 3P rollout plan

An IT team drafted a plan for the Enterprise Admin Console, the Anthropic-hosted place to configure Claude Desktop 3P. Their fleet mixes macOS and Windows laptops. The reviewer's comments follow each item.

**Plan: enter a macOS path and a Windows path in OTLP headers helper script.**
This field names the script that supplies a header for the OpenTelemetry collector, and it stores a single path. Put the macOS path in the organization-wide setting. Then create a permission policy, which overrides settings for one group, for the Windows users' group and set the field there to the Windows path.

**Plan: distribute a shared token for a managed MCP server that supports OAuth.**
Use the server's OAuth support instead. On the **Connectors** page, the **OAuth** setting offers **Auto-register (dynamic client registration)** and **Bring your own client**. With either one, users sign in individually through the browser.

**Plan: give the research group its own provider connection and keep editing the Connection page for everyone.**
The first half works: in the group's policy, click **Edit** next to **Inference provider**. The form starts from the organization-wide connection, minus request header values, which must be typed again. The second half fails. After that, the group uses only the policy's connection and model settings, and of later **Connection** page edits only those to **Disabled models** reach it.

**Plan: leave the policies in whatever order they were added.**
Check the order. Ranking follows the order shown on the **Permission policies** page, and it decides the outcome for users with several policies. Drag policies into the intended positions.